**Resuming a Code Mode session where Code Mode is off**

A Code Mode session in Claude Code can be resumed somewhere that has Code Mode off, and version 2.1.339 (December 7, 2026) changed the outcome. Such a resume had been refused. After the change, the session usually moves to the ordinary tools. That move is for good, and "usually" means it doesn't happen in every case.